One component creates the signature and a different component delivers it when your OAuth app authenticates to `auth.claude.com`. Under Claude Platform OAuth, which is in beta, the signer is your identity provider, the service in your infrastructure that publishes its public keys as a JSON Web Key Set (JWKS). The sender is your back end, which includes the signed, short-lived JWT in the body of its request. That JWT is the client assertion. Confidential clients have the option of using a client secret instead.